During code review for a board-game rulebook generator, one comment catches the reviewer's eye: "uploaded style package and its runs are never stored by Anthropic." The author had guessed, and the reviewer wants the comment to be accurate.

The style package is an Agent Skill, a bundle of instructions and resources that the app uploads and then uses in Messages API calls. Agent Skills are not eligible for zero data retention (ZDR), and they are not eligible for HIPAA. Skill definitions and execution data are retained according to Anthropic's standard data retention policy.

The status covers two endpoints:

- `/v1/skills`
- `/v1/messages` requests that use `skills`

The generator touches both, once when uploading the Skill and again when producing a rulebook with it. The reviewer asks for the comment to say that Skill data follows standard retention and falls outside ZDR arrangements.